# Worked example: reading and decoding rows from a BigQuery table

Suppose that you want typed values from table `{t}` in dataset `{d}` of project `{p}` without running SQL. The calls below come from the BigQuery REST API reference in the bigquery-api skill of Anthropic's bigquery plugin (`anthropics/claude-tag-plugins`).

**First, fetch the metadata.**

```
GET /projects/{p}/datasets/{d}/tables/{t}
```

The response includes `schema`, `numRows`, `numBytes`, `timePartitioning`, `rangePartitioning`, `clustering`, `type`, `view.query`, `materializedView.query` and `externalDataConfiguration`, and `selectedFields` can trim it. Assume that the schema holds these fields:

```json
[
  {"name": "x", "type": "INT64", "mode": "REQUIRED"},
  {"name": "ts", "type": "TIMESTAMP", "mode": "NULLABLE"},
  {"name": "a", "type": "STRING", "mode": "REPEATED"}
]
```

Each field can carry `name`, `type`, `mode`, `description` and `fields`. Of the three modes (`NULLABLE`, `REQUIRED`, `REPEATED`), the last marks an array, so `a` is an array of strings. A struct would show as type `RECORD` with nested `fields`.

**Next, read the rows** with `tabledata.list`:

```
GET /projects/{p}/datasets/{d}/tables/{t}/data
```

Rows come back in storage order, and there is no query cost. The parameters are `maxResults`, `pageToken`, `startIndex` and `selectedFields`; choose either `pageToken` or `startIndex`, since the call does not use both.

**Finally, decode each cell.** BigQuery wraps every value as a string in `{"v": "..."}`. The cell for `x` might be `{"v": "42"}`, which the schema identifies as an integer. The cell for `ts` might be `{"v": "1.7234567e9"}`, a float count of seconds since the epoch. The array `a` arrives as `{"v": [{"v": ...}]}`. A `BOOL` column would give `"true"`, and a struct would nest as `{"v": {"f": [...]}}`. Let the schema drive the conversion instead of guessing from how a value looks.